**Storage destinations**, on the Data retention page in the Claude Console, supplies one of two conditions for retiring a customer-owned Amazon S3 bucket in Enterprise Frontier Safeguards (EFS, in beta). Whether you move to a new bucket or stop using one, keep the old bucket and Anthropic's access to it until everything inside is past the retention period and the bucket is no longer listed there. Some objects stay in the bucket after that.